**Thinking blocks and edited history on Claude Opus 5.6**

Thinking blocks are the parts of a response that carry the model's thinking, and an application may send them back in later requests of the same conversation. On Claude Opus 5.6 (`claude-opus-5-6`), where adaptive thinking is always on, sending them back carries a risk: if the application has edited earlier turns of the conversation, the request can return a 400 error. Claude Platform treats this behavior under the name preserved thinking.